A developer is adding Linked billing, part of the Claude Platform OAuth beta, to a contract-drafting tool. Her back-end route that starts the approval accepts only `POST`, and the sample "Link your Claude organization" button is an `<a>` link. Her workaround is a click handler that builds and submits a hidden form.

The Claude button has a form version for routes that need a form submission. A `<button type="submit" class="claude-button">` inside a form takes the place of the `<a>` element, with the identical logo and words. The form's action is her route, and the same button CSS styles it. Here the logo is reduced to a comment:

```html
<form method="post" action="/claude/billing/link">
  <button type="submit" class="claude-button">
    <!-- Claude logo SVG -->
    Link your Claude organization
  </button>
</form>
```

If her Content Security Policy has a `form-action` directive, it also needs `https://auth.claude.com`.